Two models can share a $2 per million input price and still bill cached input differently. Claude Sonnet 5 charges 10% of base input ($0.20 per million tokens), whereas Claude Sonnet 5.6 charges 5% ($0.10). The 5% share also applies to Sonnet 5.5, Opus 5.5 and Opus 5.6, and a 2.5% share applies to Fable 5.1, Fable 5.2, Mythos 5.1 and Mythos 5.2. This model-dependent charge is the prompt cache read price.